Was proper notice given, or was it waived? That question has to be answered after a meeting is identified for minuting, and a waiver of notice is described as a common exhibit to the minutes. Alongside it come the location or platform, whether an in-person address, Zoom, Teams or telephonic, the date and time, and whether the full Board of Directors or a particular committee met. This metadata checklist belongs to the board-minutes skill of Anthropic's corporate-legal plugin.